**Why bother with a repo for Claude Tag skills? Uploading in the console works.**

It does work: you can upload individual skills, the instructions that teach Claude a tool or process, one at a time in the console with no repository. A skills repository takes more setup and gives you three things in return.

First, Claude can propose changes to the repository by opening pull requests. Second, every change goes through version control and code review. Third, you can attach the same skills to multiple bundles, the groupings of repositories and plugins under **Claude's access** in the Claude Tag admin settings, without uploading them again.